A QA tester at a real estate firm was writing a test plan for the check that runs before buyers enter a live video walkthrough. The check worked that week, and she wanted to know what could go wrong with it.

The Zoom plugin's "Probe SDK Preflight Readiness Gate" use case, which describes running Zoom's Probe SDK before users join or start a session, names three risks:

- The renderer and the report schema can drift across versions.
- Browser support changes over time.
- Incomplete cleanup can cause residual device or network usage.

She gave each risk its own line in the plan. One item rechecks the renderer and the shape of the report after a version change. Another revisits the supported browsers periodically. The third confirms that devices and the network are no longer in use once the check has finished.